Thirty-two is the most webhook endpoints that one organization can hold at the organization level in the Claude API. Disabling an endpoint stops deliveries to it but does not free a slot, since disabled endpoints count toward the total just as enabled ones do. The limit applies to organization webhook endpoints, the beta resources that belong to an organization rather than a workspace and that `POST /v1/organizations/webhooks` creates when sent the `webhooks-2026-10-07` beta header.